Identical text can produce a higher token count on a newer Claude model than on an older one. The word capacity of 1M tokens shows the shift: about 750k words on earlier models, against roughly 555k words (2.5M Unicode characters) on the current tokenizer. A 600k-word archive falls between the two estimates, under the old figure and over the new one. The model that introduced this tokenizer is Claude Opus 4.7, whose context window is 1M tokens.